Chidi, an administrator at a media company, wants to pause company-wide workspaces in Claude for a week while he tidies up, then restore everything as it was. That plan would not work. In Claude Enterprise, a project is a workspace with its own context and files, and the "Public projects" setting in Organization settings affects projects that already exist. Turning it off makes every public project private, so anyone who was not added to one loses access. No one can make a new project public while it is off, though sharing with named people or groups continues (sharing a project with a group is in beta). Switching the setting back on does not undo the change: those projects stay private. Chidi should not treat this toggle as a temporary pause.